**Can an MCP App give the user a script to download?**

Whether a script can be exported from an MCP App (the interactive UI of an MCP server, rendered in Claude) depends on its type. Claude's blocked list covers only some kinds of scripts. Sending `run.bat` or `main.js` through `app.downloadFile`, which needs version 1.1.2 or later of `@modelcontextprotocol/ext-apps`, ends in a refusal. Other script types reach the user's device after the user confirms the download in Claude's dialog, and `.py` and `.sh` are two extensions in that permitted group.